The sample P&L (profit-and-loss) narrative in the month-end-prep skill of Anthropic's Small Business plugin has five parts in sequence. First comes a bold headline giving net income and its month-over-month change. Revenue follows, together with what drove it. The third part covers gross margin and the reason it moved, and the fourth covers other expenses. It ends with a numbered watch list for the next month, which in the March 2024 sample has three items for April.